The SumUp plugin for Claude, according to its marketplace listing, enforces SumUp's security best practices throughout the development of a payment integration. The listing names four practices: keeping API keys server-side, preventing raw card data handling, ensuring server-to-server checkout creation, and requiring unique transaction references for duplicate prevention.